**A token replaced before its expiry time**

At mid-morning a gateway operator swaps out her team's tokens, hours before they were due to expire. Consultants have Claude for PowerPoint open, and their sessions still hold the old token. She expects a wave of "unauthorized" complaints.

Their setup covers this case, because the gateway configuration comes from a bootstrap endpoint, which the Claude Office add-ins (Excel, PowerPoint, Word, Outlook) call to get a token and its declared expiry. If the LLM gateway rejects a request as unauthorized before that expiry, the add-in calls the bootstrap endpoint once. When the token that comes back differs from the old one, the add-in retries the rejected request.

The retry depends on the token having changed, so the operator should confirm that the bootstrap endpoint already returns the new token.